**Our file limit is the default 30 MiB, so I set my Inference hooks server to accept 30 MiB. And if I lower the limit, every request shrinks, correct?**

Both parts need fixing. A file frame that includes content, with the file encoded in base64, runs about a third bigger than the file. At the default 30 MiB size limit, your AI security server can therefore see a frame of about 40 MiB, which a 30 MiB cap would reject. File frames without content are small.

Reducing **Largest file size (MB)** brings file frames down, but prompt frames, the requests that carry the conversation transcript, stay as large as before. A frame of any kind can't exceed 64 MiB.

File checks, which produce file frames, are in beta, and Inference hooks are for Claude Enterprise organizations only.